An approval error such as `storage_not_approved` is an unreliable detector of unapproved user profiles. In a Claude Platform workspace with Enterprise Frontier Safeguards (EFS) on, some requests from an unapproved user profile might not be refused at all, so a platform shouldn't use the error for that purpose. Requests that get through are still under EFS, and their safety data is held in the workspace's bucket.